Reviewing a pull request for a language-flashcards app, a tech lead sees a pipeline step in which a colleague typed option names from memory, borrowed from other deployment tools. The step is meant to push the team's Claude Platform resource files, and the lead wants to know which spellings are real.

The step calls `ant apply`, the command of Anthropic's `ant` CLI for keeping resources such as agents and environments as version-controlled files. Its flags include these six:

```
--dry-run
--yes
--force
--prune
--upgrade
--lock-file
```

Each is written after the command, as in `ant apply --dry-run`. The two hyphenated names, `--dry-run` and `--lock-file`, are the easiest to mistype. Any option in the pull request that is missing from this list should be checked against the `ant apply` docs on platform.claude.com, which also cover what each flag does.